**Code Mode on cloud platforms (Claude Code 2.1.331)**

Code Mode, a Claude Code mode with its own script variables and tool search, gained support in terminal sessions on four cloud platforms in version 2.1.331, released November 23, 2026. The four were Amazon Bedrock, Google Cloud's Agent Platform, Microsoft Foundry and Claude Platform on AWS. The release note named terminal sessions specifically. Running `claude --version` shows whether an installation has reached that version.